Thinking is the Claude Platform feature that lets Claude reason through a problem before it gives an answer. It also leaves a choice to the developer, who decides how much of that reasoning to see. In the Claude API the feature is configured with the `thinking` field, and a response carries the reasoning in thinking blocks. Thinking works with tool use as well, where Claude can reason before calling a tool.